The canvas-design skill in Anthropic's anthropics/skills repository lays out a two-step process for Claude. Step one is creating a design philosophy, meaning an aesthetic movement described in writing, which is saved as a .md file. Step two is expressing that philosophy on a canvas, as either a .pdf file or a .png file. The skill allows no other output formats: only .md, .pdf and .png files.